**Headers of Create Session (`POST /v1/sessions`)**

Create Session, the beta Claude API endpoint that creates a Managed Agents session, lists three headers, and each of them is optional. `anthropic-version` takes a string. `anthropic-beta` takes an array of `AnthropicBeta` values, so it can carry more than one. `anthropic-workspace-id` takes a string. These headers are separate from the body parameters, where `agent` and `environment_id` are required.